**Starting an agent according to how the project was set up**

Language and setup determine how a Claude Agent SDK agent is launched. A Python developer who installed with pip keeps the virtual environment active and types `python agent.py`, whereas one who uses uv types `uv run agent.py`. TypeScript developers go through tsx, a tool that runs TypeScript files directly, with `npx tsx agent.ts`. The exception is an existing CommonJS project, where the file needs the name `agent.mts` and starts with `npx tsx agent.mts`.